A veterinary clinic's software vendor has a Claude API feature that drafts medication summaries from patient charts. The prompts already allow "I don't know", require supporting quotes and limit Claude to the chart. With errors now rare, the vendor wants to drop the step where a vet reads each summary before it goes to a pet owner.

That review should stay. A hallucination is output that is factually incorrect or inconsistent with the supplied context, and no prompting or verification technique removes hallucinations from Claude's responses completely. Permission to admit uncertainty, direct quotes, citations and repeated runs reduce them significantly, but some can still get through. Critical information always needs validation, and this matters most when a high-stakes decision rests on it. A dosage line in a summary is that kind of information, so a vet keeps checking it against the chart.